Legacy ZDR means any zero data retention arrangement other than Enterprise Frontier Safeguards ZDR. Not every organization on Legacy ZDR can use Claude Opus 5.6, which otherwise requires 30-day data retention, and some need approval or must accept terms first. Eligibility should be checked before traffic moves. By contrast, Enterprise Frontier Safeguards ZDR allows use of the model, and nothing changes for organizations on standard data retention.